**Q: I've created a Managed Agents session in PHP. How do I actually say something to the agent?**

You send the session an event. In Claude Managed Agents (under the `beta` namespace of the PHP SDK), a prompt is a `user.message` event passed to `sessions->events->send()`. The first argument is the session ID, and the named `events:` argument takes an array of event objects, so even a single message is wrapped in an outer array.

```php
$client->beta->sessions->events->send(
    $session->id,
    events: [
        [
            'type' => 'user.message',
            'content' => [['type' => 'text', 'text' => 'Review the auth module']],
        ],
    ],
);
```

The `content` field is itself an array of blocks. Here it holds one `text` block with the instruction. `$session` is the object that `$client->beta->sessions->create()` returned earlier.